**Tutorial: finding the busiest subagent with curl in Claude Managed Agents**

Suppose a multiagent session in Claude Managed Agents (beta) has several subagents, and you want to compare their usage. Each subagent's events flow through its own session thread, identified by a `thread_id` nested beneath the session. `$BASE_URL` below is the API's base address.

Start with a helper that sends the required headers:

```bash
ma() {
  curl -sN "$BASE_URL$1" \
    -H "x-api-key: $API_KEY" \
    -H "anthropic-version: 2026-10-21" \
    -H "anthropic-beta: managed-agents-2026-04-01"
}
```

**1. Enumerate the threads.** ListThreads is paginated, so the first response may not hold all of them.

```bash
ma "/v1/sessions/$SESSION_ID/threads"
```

**2. Fetch each thread.** GetThread returns one thread carrying `usage`, `stats` and `status`, along with `parent_thread_id` and an `agent` snapshot. Compare `usage` across threads, and read the `agent` snapshot to see which agent a thread belongs to.

```bash
ma "/v1/sessions/$SESSION_ID/threads/$THREAD_ID"
```

**3. See what that subagent already did.** ListThreadEvents gives the thread's past events, page by page.

```bash
ma "/v1/sessions/$SESSION_ID/threads/$THREAD_ID/events"
```

**4. Follow it live.** StreamThreadEvents delivers that single thread over server-sent events (SSE). The path ends in `/stream` directly after the thread ID, whereas the session-level stream uses `/events/stream`.

```bash
ma "/v1/sessions/$SESSION_ID/threads/$THREAD_ID/stream"
```

In Python or TypeScript, steps 3 and 4 become `client.beta.sessions.threads.events.list` and `client.beta.sessions.threads.events.stream`. The SDK name for streaming includes `events` even though the URL does not.